**Program came back `null` on a user profile. Why?**

There are three possible causes in the `BetaUserProfilePrograms` object of the Claude API's beta User Profiles API, where a program is a set of capabilities or exemptions Anthropic approves for the entity a profile represents. The profile may have no status in that program, your organization may not be entitled to read programs, or the response you are looking at may not report that program. Retrieving the profile reports every program, which rules out the third cause:

```http
GET /v1/user_profiles/{user_profile_id}
```

A `null` there points to one of the first two.